**Decision guide: Chat, Claude Cowork or Claude Code?**

The Claude desktop app offers three ways to work with Claude: Chat, Claude Cowork and Claude Code. The same Claude sits underneath all three, and only the workspace around it differs. Anthropic's guide to deploying Claude across an organization sorts tasks among them as follows.

**Is the task a question, a rewrite or a quick brainstorm?** Choose Chat, which is fast, conversational and needs no setup. The guide's examples are asking for the one-sentence takeaway from a dense PDF, sanity-checking a claim ahead of a meeting, and making sense of a long Slack thread.

**Is the output a deliverable and not just an answer?** Choose Claude Cowork. It suits research, analysis, or a finished document, deck or spreadsheet assembled from many sources. The workspace supplies folder access, enterprise connectors, the browser, skills, scheduled tasks and plugins. Projects that the guide lists for it include:

- turning a folder of customer interview transcripts into a themed findings doc
- building a competitive landscape from a dozen vendor sites and their recent announcements
- running a scheduled Friday-morning task, such as a weekly revenue report, that pulls metrics from connected tools and drops a formatted brief into a shared folder

**Is the work writing, testing or shipping software?** Choose Claude Code, the full development environment for engineers. It provides direct codebase access, plan and code modes, visual diffs, git integration, and local or remote environments. Shipping a feature across a multi-service codebase with tests, building a web application and migrating legacy code all belong here. The guide states that Cowork does not try to replace it.